**Letting the API discard stale thinking blocks**

*I'd rather not write filtering code for thinking blocks in turns that I keep after compaction. Can the server handle it? We have Python and Go services.*

It can. When the Claude API's threshold compaction (beta) replaces history with a summary, kept thinking blocks fail the prefix check on models with preserved thinking. To have the API drop them, set `prefix_mismatch_behavior` to `"drop_block"` in your thinking block binding settings and send the `thinking-binding-controls-2026-08-01` beta header. The name varies by SDK: Go and C# spell it `PrefixMismatchBehavior`, while Java and PHP use `prefixMismatchBehavior`. One model condition applies: on Claude Sonnet 5.5 and Claude Haiku 5.5 the setting works only with `thinking: {"type": "adaptive"}`.